**Q: Suppose I've recalculated a figure and my formula and inputs look fine. What's still left to confirm under the checklist in the pitch-deck skill of Anthropic's Pitch Agent plugin?**

Two of the four parts remain in `calculation-standards.md` (anthropics/financial-services repository): output verification and consensus verification.

Output checks confirm that your result matches the figure stated in source data, and a mismatch calls for investigating differences in methodology. They also confirm that rounding is applied consistently and that results are plausible, with no order-of-magnitude errors.

Consensus checks concern figures combined from several estimates. All sources should be included in range calculations, the method for excluding outliers should be documented, and midpoints should be averaged correctly. Range bounds should be the actual minimum and maximum or a documented subset.